**Q: I've got two jobs this quarter. I'm planning a new territory, and I'm also supposed to work out which current accounts could expand. Do I use the same kind of Common Room record for both?**

They call for different object types. The Prospector usage guide in the Common Room plugin, a partner-built plugin in anthropics/knowledge-work-plugins, recommends `ProspectorCompany` for territory planning and top-of-funnel list building. That type covers net-new companies, so it fits your territory work. For prioritizing warm accounts, expansion candidates and intent signals, the guide recommends `Organization`, the type for accounts already in Common Room. Your expansion review belongs there. The guide also says never to mix the two types in the same list, so the two jobs produce separate lists.